# Decision guide: does openshell-policy cover the risk in question?

The `openshell-policy` reference in anthropics/claude-quickstarts (`managed-agents/self-hosted-sandboxes/openshell-policy`) places the tools of each Claude Managed Agents session in an NVIDIA OpenShell sandbox. Match the concern to what the design says about itself.

**It aims to cover these needs:**

- A fixed upper limit per kind of agent. A person decides that limit, called the ceiling.
- Assurance that sandboxes respect the limit. None runs a policy until OpenShell's prover has proved it inside the ceiling.
- A small starting policy. Each kind of agent begins with what its sessions were seen to use, worked out in staging and merged by a person.
- A record of every step.

**It covers this one in part:** compromise of the agentpolicy account. The ceiling survives, because under `protect_signers` the account is able neither to sign nor to replace the signers file. Everything else is exposed. The account writes the ledger, the environment map and `policy.yaml`, and because it holds the gateway certificate it can approve any rule on any sandbox until the next `verify-sandbox` of that sandbox.

**It does not cover these:**

- Deciding what an agent should be allowed to do at all. That is the ceiling itself, which a human chooses.
- Data leaving through a host the agent is allowed to reach. No control and no proof in the design stops it.
- Escape from the workload container, which is the boundary of OpenShell and Docker.
- An old signed ceiling being put back. Nothing prevents it, and the design records it among its open points.